**Q: After a credited retry, do I need a warm-up call so the new model has my conversation cached for the following turn?**

No. Fallback credit on Claude Platform (in beta, header `fallback-credit-2026-07-01`) lets you retry a refused request on a different model, called the fallback model, without paying to cache the conversation a second time. It alters the bill and leaves caching alone. The credited retry still writes the cache on the fallback model, and the next turn on that model can read it.

The `usage` numbers can be misleading on this point. The credited tokens are reported under `cache_read_input_tokens` instead of `cache_creation_input_tokens`, which reflects how they are priced. The write happened regardless.